Dele handles setup for a small studio where one programmer works on a Mac, another on Ubuntu and a third on Windows. All three write C++ and want better code assistance in Claude Code, and Dele needs to know what else must be on each machine.

The Clangd LSP plugin requires clangd, the LLVM/Clang language server, to be installed on the user's system. The install command differs by platform.

On macOS:

```
brew install llvm
```

On Ubuntu/Debian:

```
apt install clangd
```

On Windows:

```
winget install LLVM.LLVM
```

Dele runs the matching command on each of the three machines. With clangd in place and the Clangd LSP plugin installed, the language server activates automatically when a programmer opens a C or C++ file.